Sheet-music scans sit in two folders on a choir director's laptop, and the house rules for her arranging assistant are split between a prompt string and several `CLAUDE.md` files. Her nephew, who built it on the Claude Agent SDK, wants to move it to Claude Managed Agents (beta). Both inputs change form.

The folders were set with `cwd` and `add_dirs` (`additionalDirectories` in TypeScript), which point at local paths. A managed agent gets its files as session resources instead, so he uploads or mounts them for the session.

The instructions came from `system_prompt` (`systemPrompt` in TypeScript) plus the `CLAUDE.md` hierarchy. These merge into one `system` string on the agent, spelled `System` in C# and Go and `system_` in Ruby. In Python:

```python
agent = client.beta.agents.create(
    name="arranging-assistant",
    model="claude-opus-5-6",
    system="You arrange music for an amateur choir. Keep vocal ranges comfortable.",
)
```